Who created a federation rule, who last updated it and who archived it can each be traced to an actor's tagged ID of the `user_` or `svac_` kind. Those IDs are stored in `created_by_actor_id`, `updated_by_actor_id` and `archived_by_actor_id`, paired with the companion fields `created_at`, `updated_at` and `archived_at`. The Anthropic Terraform provider exposes this audit information on the items returned by its `anthropic_federation_rules` data source.